**We archive agent transcripts from Claude Haiku 5.5 in production, and I'd like to continue some of them from the separate account that our evaluation team uses. What's the right way to replay them?**

Send each transcript back through the account that originally produced it, which here is the production account. Claude Haiku 5.5 transcripts can contain thinking blocks, the content blocks of type `thinking`, because adaptive thinking is on by default. Those blocks work only in the producing account or in an account linked to it, so an unlinked evaluation account can't use them.

If your archive mixes transcripts from several accounts, record the originating account with each one and route the replay by that record. Also keep the history append-only when you send thinking blocks back: on Claude Haiku 5.5, changing earlier turns invalidates them.